**A request that disagrees with the resource as it stands now**

Some failures have to do with the state of the thing being changed. An agent update built on an out-of-date version is the typical case on the beta Claude Managed Agents endpoints: the `version` supplied is stale, so the request clashes with the agent's current state. Such a request comes back with status 409, and the error type reported in the body is `conflict_error`. Detection belongs on the status code and never on the changeable message text.